**A member disconnected from Claude in Slack, but their conversations remain**

Selecting **Disconnect** in Slack removes a member's account link but not their earlier direct-message conversations with Claude or the notes attached to them. The same is true if an Owner switches direct messages off, or if the member's Claude account is deleted on a Team or Enterprise plan. These Claude Tag records go away with the workspace: they are deleted once the workspace the member wrote from is disconnected or has the app uninstalled (on Enterprise Grid, uninstalling may not always delete data), or once the Claude organization itself is deleted.